**Postmortem: two rejected requests caused by our own cleanup code**

*System:* a Python agent that calls the Claude API with `claude-opus-5-5` and the regex tool search tool (`tool_search_tool_regex_20251119`). Tool search is a server-side tool that finds deferred tools, meaning those marked `defer_loading: true`, and points to them with `tool_reference` blocks.

*First failure.* Our loop answered every tool call that it saw in a response. That included the `server_tool_use` block, whose ID begins with `srvtoolu_`. The search had already run on Anthropic's servers, and the API rejects any request that contains a `tool_result` for that ID. Only the discovered tool's `tool_use` block should be answered.

*Second failure.* To shrink requests, a helper removed deferred definitions from `tools` after the first turn. The history still referenced a removed tool, which produced a 400 `invalid_request_error` of the form "Tool reference 'unknown_tool' not found in available tools". The API expands `tool_reference` blocks throughout the conversation history, which is what lets Claude reuse a discovered tool later without searching again. Each referenced tool therefore needs its complete definition in the request.

*Corrected step,* working on parsed JSON:

```python
def extend(messages, assistant_content, run_tool):
    messages.append({"role": "assistant", "content": assistant_content})
    results = [
        {"type": "tool_result", "tool_use_id": b["id"], "content": run_tool(b)}
        for b in assistant_content
        if b["type"] == "tool_use"
    ]
    if results:
        messages.append({"role": "user", "content": results})
```

*Rules adopted:*

1. Assistant content goes back unchanged, with its `server_tool_use` and `tool_search_tool_result` blocks intact.
2. Results for discovered tools go in a user message.
3. Every follow-up request sends the same `tools` array: the search tool plus all deferred definitions, each with `name`, `description`, `input_schema` and `defer_loading: true`.